"Building an AGI-Pilled Company" is a webinar that the Claude Startup Webinars series listed for December 10, 2026. That series offers live monthly sessions for Claude Startups members, in which the Anthropic team and partners go deep on a topic startups are working through. Its page on claude.com showed this webinar as the second of two entries.